An engineer wants to link each Claude request to the user or feature that sent it, inside the application's own traces (full records of a request through the system). If the application uses the Messages API through Bedrock, that tracing is available with any model. Planning should stop at the Messages API, however, since it is the only API listed with support there. This is the scope of OpenTelemetry tracing on both Amazon Bedrock and Amazon Bedrock (bedrock-runtime).